Early tester feedback on Claude Fable 5.2's writing produced two comparisons. Against Claude Fable 5.1, testers rated the newer model's writing higher. Against Claude Opus 5.5, they found it similar in clarity. Even so, a final report after long agentic work on Claude Fable 5.2 has to make sense on its own, since its readers usually have not seen the tool calls or files behind it.